Marcus, a technical writer, leaves a Claude Code session running on his desktop and continues it from elsewhere over Remote Control. Halfway through, he wants Claude's replies presented differently, and he has been pasting the same formatting request into each prompt to get that.

Claude Code has output styles for this, and version 2.1.269 (September 11, 2026) added the `/output-style [name]` slash command to list them and switch between them. The command was added for Remote Control too, as well as for cloud sessions and other headless sessions, so Marcus can use it without returning to his desk.

```
/output-style [name]
```

He uses the command to list the output styles, picks one, and passes its name in place of `[name]` to switch the session to it.